Marcus is adapting a LlamaIndex example for his team's lengthy vendor reports and notices that answers never draw on the back half of a file. He suspects a line that he copied without reading.

The Claude Cookbook recipe for `SubQuestionQueryEngine`, published March 1, 2024 with Claude Opus 5.5 as the LLM, builds one `VectorStoreIndex` per filing and indexes only the first 100 pages of each. Here `lyft_docs` and `uber_docs` are the loaded pages of the Lyft and Uber 2021 10-K filings:

```python
from llama_index.core import VectorStoreIndex

lyft_index = VectorStoreIndex.from_documents(lyft_docs[:100])
uber_index = VectorStoreIndex.from_documents(uber_docs[:100])

lyft_engine = lyft_index.as_query_engine(similarity_top_k=5)
uber_engine = uber_index.as_query_engine(similarity_top_k=5)
```

The Python slice `[:100]` leaves the rest of the 238-page and 307-page filings out of the indexes, so Marcus should check that slice. Each index becomes a query engine through `as_query_engine` with `similarity_top_k=5`.